Checking what information a team's AI tools can reach opens a discussion about access. Asking colleagues to name the hardest task they can finish with AI, and to explain how, opens one about skills. Presenting the list of AI mindsets at a team meeting and debating which matter most to the work covers mindsets. These are the three ways to begin an AI fluency conversation with a single team that Claude Academy suggests in "Building AI-fluent organizations."